# Design note: a member-removal job built on the Claude API

This note covers a small internal job that removes members from an organization using the Claude API's Remove User endpoint, `DELETE /v1/organizations/users/{user_id}`.

**Input.** The endpoint accepts one path parameter, `user_id`, a string containing the ID of the User to remove. The job therefore takes a list of user IDs and makes one request per ID.

**Recording results.** After each success the job stores the `user_id` field from the response. The response also carries a field named `id` with the user's ID, but `id` is deprecated in favor of `user_id`. The two always hold an identical value, so the job ignores `id`.

**Classifying failures.** The job branches on `error.details.error_code` in the response body, which is where Remove User reports the error codes particular to it. A fallback branch is also needed, because any method of the Claude API can return the general HTTP errors. Failures that reach the fallback are logged for a person to examine.

**Overlapping changes.** When another change to the organization's members is in progress, Remove User answers with HTTP status 409 and the code `concurrent_membership_change`. The correct handling is to retry the request after that change completes. Two decisions follow. The job sends its removals one after another, so that its own requests do not overlap. It also treats a 409 with this code as retryable and puts the user ID back in the queue for a later attempt instead of marking it as failed.